**Design note: plugin limits in a Claude Enterprise organization with custom roles and group configurations**

*Goal.* Some members may build their own skills and plugins, and new marketplaces should come only from approved Git repositories.

**Who may create.** Two layers must agree. The organization-wide switch is **User-created skills**, or **Members can create plugins** where **Policy** is its own page. A member with custom roles additionally needs **Create skills** in at least one role, set on the role's **Capabilities** tab at **Organization settings > Roles**. Since a role can't grant a capability that's off for the organization, we leave the switch on and grant **Create skills** only in the roles meant for builders.

**Where marketplaces may come from.** An Owner goes to **Organization settings > Claude Code** and adds keys under **Managed settings**: `strictKnownMarketplaces` for the allowlist, `blockedMarketplaces` for the blocklist, or both. We use the allowlist, with one entry for our GitHub repository in this form:

```json
{ "source": "github", "repo": "your-org/approved-plugins" }
```

**Placement.** Because we use group configurations, the allowlist goes into each one and into the catch-all. A group configuration created later needs the list as well.

**Side effect on developers.** The lists reach beyond claude.ai. Claude Code applies them to its own marketplaces, Anthropic's official marketplace included, even though claude.ai doesn't check Anthropic-built marketplaces against them. Any plugin a member installed in Claude Code from a marketplace that the lists don't permit stops loading. Before the change, we ask developers which marketplaces they installed from and decide whether the official one stays permitted.